# Timeline: The Life of a Clinic Deadline in the `/deadlines` Skill

This sequence follows one deadline through the `deadlines` skill of the legal-clinic plugin, part of Anthropic's claude-for-legal GitHub repository.

**It surfaces.** When `/client-intake`, `/draft` or `/status` turns up a deadline, that skill should hand it to `/deadlines` with fields pre-populated. The student confirms and adds it.

**It is logged.** The `--add` mode records case ID and name, practice area, type, a one-line description, due date, the owner student and the deadline's origin, such as a court order, a statute or a contract cure period. An `id` of the form `[case]-[short-desc]-[YYYY-MM]` is generated automatically. A match on case_id, type and due_date with an existing entry is flagged as a likely duplicate, and the skill asks before adding.

**It is reported and revised.** The default mode, `--report`, rolls up all cases into overdue items and those due within 3, 7 and 14 days, with views by owner and practice area and flags for unassigned deadlines. Changes go through `--update [id]`, which logs a dated note. Claude is told to confirm each write before committing it.

**It approaches.** Warning thresholds are configurable and default to 14, 7, 3 and 1 days out. Warnings do not surface on their own; they appear when `/deadlines` or `/status` is invoked.

**It changes hands or runs late.** `/semester-handoff` passes the deadline list to the next student. An overdue item stays flagged until explicitly resolved, since the supervising attorney answers for a miss.

**It ends.** `--complete [id]` marks it done once the student confirms the work was really filed or submitted. `--close [id]` ends it without completion and needs a rationale in the notes.